`allow_mcp_servers` is a networking setting on a Claude Managed Agents (beta) environment. Set to `true`, it disables a check made by `limited` environments: session creation returns a 400 error if the agent declares an MCP server, such as GitHub's, whose host is missing from `allowed_hosts`. The setting is spelled `allowMcpServers` in Java, `allowMCPServers` in PHP, `AllowMcpServers` in C#, and `AllowMCPServers` in Go. The host list is `allowedHosts` in Java and PHP, and `AllowedHosts` in C# and Go.